"Building AI-native across industries with NTT, Mizuho and Mercari" was a session at the Code with Claude event, held on the Founder stage. It took the form of a conversation among leaders from three companies: NTT, Mizuho and Mercari. They compared what building AI native looks like in three different sectors, namely telecommunications, banking and consumer commerce.